Listing variables or variable groups in Zoom Contact Center takes a dedicated OAuth permission, apart from the one for getting a single item. In the granular scopes reference of the Zoom plugin for Claude (anthropics/knowledge-work-plugins), the list scopes are `contact_center:read:list_variables:admin` and `contact_center:read:list_variable_groups:admin`. Creating, getting, updating and deleting one item use the actions `write`, `read`, `update` and `delete` respectively, on the resource `variable` or `variable_group`, as in `contact_center:update:variable:admin` and `contact_center:write:variable_group:admin`.